Chasing a bug late in the evening, a backend developer sprinkles debug messages through an agent's Python code, redeploys, and finds none of them in the cloud logs. She is working on riv2025-long-horizon-coding-agent-demo, the archived re:Invent 2025 agent that runs on AWS Bedrock AgentCore, and its CLAUDE.md explains the silence: `print()` output is invisible in CloudWatch.

The project's logs reach CloudWatch through OTEL auto-instrumentation, and according to those notes it captures only output from Python's `logging` module. Messages written with `print()` never go through that module, so they do not show up. The project's advice is to use `logger.info()` for anything that needs to be seen. For the developer, that means replacing each debugging `print()` call with a `logger.info()` call, then rebuilding and pushing the Docker image, since agent code changes require a new image.